**Shortest correct way to carry a compacted conversation forward in the Anthropic Python SDK?**

Append the whole response content as the assistant turn:

```python
messages.append({"role": "assistant", "content": response.content})
```

That line matters because of how threshold compaction works on the Claude Messages API (beta `compact-2026-01-12`, edit type `compact_20260112`). When the token trigger is reached, the API writes a summary of older context and returns it in a `compaction` block. The conversation continues with the shortened prompt only if your later requests include that block, and sending it back is your client's job. Appending `response.content` in full captures the `compaction` block together with everything else in the reply, so you need no special handling to pick it out.